A journalist testing learning tools types search phrases into Claude to find courses on Anthropic's learning site, and she asks where those words end up.

According to the Claude Academy connector's listing in the claude.com marketplace, its server logs never record search text, and they never record who the user is. The listing adds one qualification she should note. Where search ranks results by meaning, one of Anthropic's service providers also processes the search words. So for her article, the accurate account has two parts: the listing says the connector's logs keep neither her search text nor her identity, and in the case of meaning-based ranking, her search words also pass through a service provider working for Anthropic.